**Hi! First week on this. Is the Claude Tag API only for pushing config into Slack, or can it also tell me why Claude acts a certain way in one channel?**

It covers both jobs. The Claude Tag API (beta, Claude Enterprise only) can change how Claude behaves in a Slack channel or workspace, and it can audit Claude Tag settings by showing which settings apply and where each comes from.

The origin matters because settings exist at three levels: your organization's Slack defaults in claude.ai, each workspace, and each channel. In a channel's JSON, `settings` holds only what the channel itself stores, not what it inherits, and `sources` names the level that each stored value comes from. Reading needs a key with `read:claude_tag`; changes also need `write:claude_tag`.